One project's November cost under code `CC-4410` comes back in this shape, with other `group` fields omitted:

```json
{
  "starting_at": "2026-11-01T00:00:00Z",
  "ending_at": "2026-12-01T00:00:00Z",
  "group": {
    "claude_project_id": "claude_proj_01KGp4eZNug9ri4kE35RSppq",
    "tags": {"claude_project": {"cost_code": "CC-4410"}}
  },
  "cost": {
    "currency": "USD",
    "amount": "86400.000000",
    "list_amount": "96000.000000",
    "requests": 3120
  }
}
```

The tag value is nested under `tags`, then `claude_project`, then the tag key. Because usage can lack a value, Python SDK code looks it up with `(row.group.tags or {}).get("claude_project", {}).get("cost_code")`. The object is one row of the `data` list in a Claude Enterprise cost report grouped by claude.ai project and project tag, a beta feature of the Usage and Cost Analytics API.